**Why does Claude Code in WSL ignore our Windows policy?**

*The HKLM policy works on the Windows side, but Claude Code running inside WSL on the same PC acts as if it isn't there.*

That is the default behavior. Inside WSL, Claude Code reads managed settings (organization policy) only from the Linux location, `/etc/claude-code`. To extend the Windows policy to WSL on the same machine, set `wslInheritsWindowsSettings: true` in one of the two admin-only Windows sources: the `HKLM\SOFTWARE\Policies\ClaudeCode` registry key, or the `managed-settings.json` file in `C:\Program Files\ClaudeCode`. In the file, it looks like this:

```json
{
  "wslInheritsWindowsSettings": true
}
```

Either source is sufficient.